After a reorganization at an insurer, a compliance manager learns that two internal policies have new owners and that a different person now sorts incoming gaps by severity. He needs his regulatory tooling to reflect both.

Two sections of the regulatory-legal plugin's profile, in Anthropic's claude-for-legal repository, hold this information. The policy library section records the internal policies that the library indexes, the path to each, and an owner per policy. The gap response process section records who triages, the SLA for each severity, and the downstream owners: policy, product and training.

He updates them with `/regulatory-legal:customize`. Because that skill works one change at a time, he changes the policy owners in the Policy library group and then the triage person in the Gap response process group.